**Management wants the CA swap on our Helm tunnel undone. How do we return to the previous CA?**

This works for a Claude Enterprise MCP tunnel with your own CA, provided the old CA is still active with more than 90 days left. `helm rollback` won't do it. Instead, set `certificates.caSecret` back to the old Secret's name and run setup again: `helm upgrade` with `--set setup.force=true` at your recorded chart version and digest, or on Argo CD one full sync with `setup.skip: false`, set back to `true` afterward. Repeat the `openssl verify` check and the rollout restart using the old `ca.crt`, before anyone revokes the new CA. Don't revoke the old CA. Finish by revoking the unused certificate and deleting the new Secret.